# Worked example: moving seats between two organizations in Claude for government

A city's Claude for government deployment has two organizations, Parks and Transit. Each organization must be linked to exactly one billing account, and here both share the same one, which Anthropic set up. The account has a pool of 100 seats on one seat tier. A seat entitles one person to use Claude, and a seat tier is the category that every seat belongs to.

| Organization | Current seats | Target seats |
|---|---|---|
| Parks | 60 | 50 |
| Transit | 40 | 50 |
| Left in pool | 0 | 0 |

Transit needs ten more seats, and Parks has only 45 people seated on the tier. Seats move between organizations on the same billing account by lowering one allocation and raising the other on the **Seats** page in the tenant admin portal.

**First attempt.** The tenant administrator enters 50 under Transit and clicks its **Save**. The two organizations would then hold 60 + 50 = 110 seats against a pool of 100, so the save is rejected.

**Second attempt.** With no seats left in the pool, the reduction has to be saved before the increase.

1. Under Parks, the administrator changes the number field from 60 to 50 and clicks the **Save** for Parks. The change takes effect immediately, and ten seats are now unallocated.
2. Under Transit, the administrator changes 40 to 50 and clicks the **Save** for Transit. The total is 100, which fits the pool.

Had ten or more seats been unallocated at the start, Transit's increase would have fit the pool without waiting for a reduction.